**Validating an MCP OAuth credential held in a vault**

When an MCP OAuth credential in a vault needs validating, the Claude API has a dedicated call for it. The request starts from the credential's own path, which names the vault and then the credential, appends `/mcp_oauth_validate`, and uses POST: `POST /v1/vaults/{vault_id}/credentials/{credential_id}/mcp_oauth_validate`. The beta Vaults API calls this operation Validate an MCP OAuth Credential.